A translation agency is closing the Slack channel for a finished localization job. Its developer has the ID of the toolset that Claude used there and the ID of the channel, and assumes that this pair is enough to remove the tools.

The Claude Tag API, a beta limited to Claude Enterprise organizations, asks for a different pair. The toolset is a Bundle, with an ID that starts with `capp_`. Its attachment to the channel is a Bundle target, with an ID that starts with `btgt_`. Detaching takes the target's ID and the Bundle's ID together. The step before detaching is to look up where the Bundle is attached, which serves two purposes: it supplies the `btgt_` ID, and it reveals other attachments. Those matter because detaching removes a single attachment, and Claude keeps the access through any other, such as one on the channel's workspace.